**Avoiding hand grading on every eval run**

Anyone who scores open-ended answers by hand pays that cost again each time the evaluation is re-run. With dozens, hundreds or thousands of test questions, the chore grows tiresome very fast. A way out is to give the job to Claude itself, so that a model judges the outputs in place of a person. The Claude Cookbook recipe "Building evals" (March 3, 2024) demonstrates this approach under the name model-based grading.